**Q: So I called `startVideo()` on the video helper in my Zoom Video SDK app for Windows, thinking that would switch video on for the whole session, but I still can't see anybody else. Shouldn't that call cover them?**

No. In the Zoom Video SDK for Windows, helpers control only your own streams. This call starts your camera:

```cpp
videoHelper->startVideo()
```

Seeing other participants requires subscribing to their Canvas or Pipe. With the Canvas API the SDK renders to your window handle (HWND), and with the Raw Data Pipe your app receives YUV frames. The `video-sdk/windows` skill in the partner-built Zoom plugin for Claude lists this among its critical discoveries and refers readers to `concepts/singleton-hierarchy.md`.